**`role: "system"` entries: operator authority, no enforcement**

A `role: "system"` entry in `messages` changes Claude's instructions during a conversation while the top-level system prompt stays identical, which keeps thinking valid on models with preserved thinking. It's available on Claude models that accept system messages, and Claude reads it as coming from the operator, the party building the application.

```json
{"role": "system", "content": "Plan mode is off. You can edit files."}
```

Sending one doesn't guarantee that Claude complies. A restriction such as read-only mode has to be applied by the code that executes the tools.